**Includes and namespace for an audio listener header**

Before a listener class can derive from `IMeetingAudioCtrlEvent`, the Zoom Windows Meeting SDK's audio listener interface, its header needs the right preamble. In the Zoom plugin's architecture guide, `<windows.h>` comes first, `<cstdint>` second, the SDK's `<meeting_service_components/meeting_audio_interface.h>` third and `<iostream>` last. A `using namespace ZOOM_SDK_NAMESPACE;` line follows, and the class declaration comes after it. The example file that opens this way is named `AudioEventListener.h`.

```cpp
#include <windows.h>
#include <cstdint>
#include <meeting_service_components/meeting_audio_interface.h>
#include <iostream>

using namespace ZOOM_SDK_NAMESPACE;

class AudioEventListener : public IMeetingAudioCtrlEvent {
```